**Predict the output: two middlewares with print statements**

*I'm learning the Anthropic Python SDK. What does this client print each time it sends a request?*

```python
from anthropic import Anthropic


def logging_middleware(request, call_next):
    print("log before")
    response = call_next(request)
    print("log after")
    return response


def timing_middleware(request, call_next):
    print("time before")
    response = call_next(request)
    print("time after")
    return response


client = Anthropic(middleware=[logging_middleware, timing_middleware])
```

It prints `log before`, `time before`, `time after`, `log after`, in that order.

Middleware is code that runs around each request, and `call_next(request)` forwards the request to the next handler. The logging middleware was registered first, so it wraps the timing middleware, which is the inner layer. Logging starts first and finishes last, and both timing lines fall between the two logging lines. Middleware runs on every attempt, so an automatic retry prints the four lines again.